**Avoiding empty plan files when capturing plan mode output**

A regex can match a pair of `<plan></plan>` tags that hold nothing useful, so an extraction step may appear to succeed and still produce an empty plan file. The Claude Cookbook chief of staff notebook, which runs a Python Claude Agent SDK agent with `permission_mode="plan"` (plan only, no execution), guards against this false positive with a length test. Tagged content of 200 characters or fewer counts as no plan and gives `None`. The test sits at the end of the notebook's `extract_plan_from_text` function, where `extracted` holds the stripped text found between the tags:

```python
if len(extracted) > 200:
    return extracted
return None
```